How much the work depends on your own computer decides the Claude Code tool. When all tasks rely on a device emulator, a local database, or a VPN-only API, choose a local session, or agent view for several sessions at once. When the dependency is only local files, upload them to a project. When a local database or tool comes up now and then, have Claude run that one thread on your computer and remain in Projects, the public beta on Pro, Max, Ultra, Team, and Enterprise plans.